**Q: Our repo has conventions everyone's agent should follow. If I put them in CLAUDE.md for the Claude Agent SDK, what do I gain, and does it remove anything?**

CLAUDE.md suits that job. It's a per-project file that you manage on the filesystem and version-control along with the project. Its scope is project-specific, so it's reusable within that project.

It removes nothing, because CLAUDE.md allows additions only. The tool guidance and built-in safety of the `claude_code` preset, the system prompt that the Claude Code CLI uses, stay in place. The `settingSources` option (`setting_sources` in Python) determines which CLAUDE.md files load, and leaving `'project'` out turns off the project's file. For complete control instead of additions, you'd need a custom `systemPrompt`.